**Worked Example: A New User Reviews an Ad Account with Meta Ads by Markifact**

Consider a marketer who has added the Meta Ads by Markifact plugin to Claude and wants to review spending on a company's Facebook and Instagram ads. The steps below match each need to what the plugin's marketplace listing describes.

**Step 1: Learn the workflow.** The marketer has never used the plugin. The getting-started component fits this stage, since it is meant for onboarding. It teaches how to discover and run marketing operations, how to select connections and accounts, and how to work with files.

**Step 2: Examine the account.** With an account selected, the task moves to the meta-ads component, which handles Facebook and Instagram ads through Markifact. A wasted spend review is among its stated uses, as are account audits, creative fatigue reviews and Meta Ads reports. The listing says that Markifact's Meta Ads MCP pulls reports with breakdowns.

**Step 3: Make changes.** Suppose the review leads the marketer to lower one budget and build a new ad set. According to the listing, the Meta Ads MCP manages budgets, bids, audiences and creatives, and it builds campaigns, ad sets and ads. Changes to campaigns are also a use of meta-ads, along with audiences and lead forms.

**Step 4: Approve.** The listing states that every change waits for the user's approval. On that description, both the budget reduction and the new ad set remain pending until the marketer approves them.